**Fewer approvals for MCP tools in Claude Managed Agents**

MCP tools in Claude Managed Agents wait for approval by default. If the user asks for fewer approvals and accepts unreviewed calls to a third-party service, per-call evaluation can be switched on in two steps. First, list the MCP server in the agent's `mcp_servers`:

```json
{ "type": "url", "name": "github", "url": "https://mcp.example.com/github" }
```

Second, add an entry to `tools` whose `mcp_server_name` matches that name:

```json
{ "type": "mcp_toolset", "mcp_server_name": "github", "default_config": { "permission_policy": { "type": "auto" } } }
```

That entry is an `mcp_toolset` using the `auto` permission policy.